**I added a domain to the session's allowlist mid-run, but one subagent still can't fetch it. Did the update miss that thread?**

Probably not. In a Claude Managed Agents (beta) multiagent session, updating the tools of an idle session reaches every thread, and each thread applies the new lists from its next turn. What the update leaves alone is the subagent's own lists. An agent listed in `predefined_agents` of `subagents` keeps the `allowed_domains` and `blocked_domains` that its definition had when the session was created.

Because allowlists intersect, a host must be covered by every list. If you add `example.org` to the session's `web_fetch` allowlist while the subagent's own allowlist holds only `example.com`, that subagent still can't reach `example.org`.